An astronomy club's developer runs three separate stages to prepare observing nights: one looks up comet news, one asks a stronger model for a strategy, and one executes shell scripts. The stages could be a single Messages API tool list.

The advisor tool (beta on the Claude API, header `advisor-tool-2026-03-01`) lets an executor model consult a higher-intelligence advisor model, and it composes with server-side tools such as web search and with client-side tools that the application defines. All of them go in the same `tools` array, shown here in Python:

```python
tools = [
    {"type": "web_search_20250305", "name": "web_search", "max_uses": 5},
    {"type": "advisor_20260301", "name": "advisor", "model": "claude-opus-5-6"},
    {
        "name": "run_bash",
        "description": "Run a bash command",
        "input_schema": {
            "type": "object",
            "properties": {"command": {"type": "string"}},
        },
    },
]
```

Within one turn, the executor can search the web, call the advisor and invoke `run_bash`. The advisor's plan can inform which tool it reaches for next.